# Questions about automatic import in Claude Desktop

Automatic import applies when an organization moves Claude Desktop to the Enterprise Admin Console. The answers about what migrates assume that it is on and that the device runs Claude Desktop 5.11492.0 or later.

**Do users approve the import?**
No. The app copies their earlier work on the same device without asking, and the work then shows under the organization.

**Who controls it, and where?**
An admin opens **Organization settings > Desktop 3P > Capabilities**, clicks the **Automatically import earlier third-party sessions** switch under **Claude.ai data import**, and clicks **Save changes**.

**Will the sidebar look familiar?**
Sessions from the Claude and Code tabs land in their custom groups, and tasks keep their connected folders.

**Do attachments come along?**
Sessions in the Claude tab keep their attached files, with some exceptions, while files attached to Code sessions stay behind. The files left out include configuration files such as `CLAUDE.md`, `.mcp.json`, and `.env`, and any that a nearly full disk had no room for.

**What about memory and instructions?**
Memory migrates unless the user paused it. Global instructions and **Instructions for Claude** migrate unless the user already set them in the organization.

**Are all scheduled tasks included?**
They migrate with their history, except one-time tasks whose time has passed.

**Which plugins and skills make the move?**
Uploaded plugins do unless `userPluginUploadsEnabled` is `false`, and saved skills do unless `skillCreationEnabled` is `false`. Optional organization plugins that a user turned on migrate if the organization offers them from its plugins directory, from a marketplace served by its inference gateway, or from a marketplace at the same repository or URL as before.